"Can the worst outputs be pasted right under their scores?" asks the owner of a podcast show-notes generator built on the Claude API. Several of the low scores belong to the test split, the eval cases held out from the session that proposes changes in a hillclimb (rounds of changes, each scored on the eval).

For those cases, Claude Platform's hillclimb workflow allows only a link. On an extra results page, the static HTML page built beyond `report.html`, a test-split transcript, artifact or judge explanation is never quoted or embedded; the page points to the file instead. The change-proposing session never opens such a file either, because it must not see held-out content. So the generated show notes for a test case, its transcript and the judge's explanation each become a link beside the score.